Which ID goes first depends on whether a Python SDK call targets a whole Claude Tag Bundle or one of its host rules, called domain entries. Adding or listing entries puts the Bundle's `capp_` ID first, in `create` and `list`. Reading a single entry puts its `apr_` ID first and moves the Bundle ID to a keyword, in `retrieve`:

```python
client = anthropic.Anthropic()

domain = client.beta.organization.claude_tag.bundles.domains.retrieve(
    "apr_01Tk7mWb4XcQ9dF2yLs8Vn3e",
    bundle_id="capp_011CZkZjLP1cWxj5EtMmdgbq",
)

print(domain.match.hosts)
```

Use of the Claude Tag API, currently in beta, requires a Claude Enterprise organization.